Not every tool in a Claude Opus 5.6 request qualifies for schema enforcement. A candidate must be a custom tool, and its `input_schema` has to stay within the JSON Schema limitations, for instance with `additionalProperties: false` on each object. The work also includes taking out nonstandard schema keywords and writing handling for output that doesn't match the schema. Tools that qualify get strict tool use through the `strict: true` field.